**Q: I kick off long jobs in Claude at my desk and then get pulled into meetings all afternoon. With unified Claude on our Enterprise plan, am I stuck waiting until I'm back?**

No. Tasks in unified Claude, the Claude Enterprise experience that merges chat and Cowork, run in the cloud. You can start one on desktop, step away, and check on it or pick it up from web or mobile, if your organization allows it. Some local tools do need the Claude desktop app open on your computer.

Unified Claude hasn't yet reached organizations that use zero data retention for Claude Code, the HIPAA-ready configuration, or customer-managed encryption keys.